After an MCP connector has been added or removed, a law school clinic using Anthropic's legal-clinic plugin can refresh `## Available integrations` in its CLAUDE.md without changing the role, ethical preconditions, supervision style or practice-area templates. Only the availability check for Clio and document storage, taken from Part 0 at the start of the setup interview, is repeated. The way to do it is to run the claude-for-legal cold-start-interview skill with its `--check-integrations` argument:

```
/legal-clinic:cold-start-interview --check-integrations
```